Close it or clean it: those are the choices for a shell in which you signed in to a Claude Console organization with the `ant` CLI and the `org:admin` scope. Exiting discards the environment changes, which existed only in that shell. Keeping it open means reversing them yourself. Restore your API key in `ANTHROPIC_API_KEY` if you work with one, and remove the exported admin token by running `unset ANTHROPIC_AUTH_TOKEN`.